Six rounds into tuning a Claude-powered real estate listing writer, a developer discovers that the grading rubric for rental listings asks for something the prompt never requested. He patches the rubric and plans to score only round seven with it, leaving the earlier numbers alone.

In `/claude-api hillclimb`, a rubric change midway through calls for more. Re-grade everything: every variant is re-graded in place from stored outputs. Quantify the shift by comparing old and new grades before overwriting, counting how many cases moved and checking whether the variant ranking changed. Then decide, with the person who owns the run, whether the existing rounds still stand.

If the previous best remains best and its lead over baseline held, the loop continues. If the ranking flipped or the lead collapsed to noise, earlier rounds were tuned to the wrong signal, and the proposal is to restart from baseline.